**Q: A colleague told me tool search is turned off for Claude Code on Google Vertex AI. We run newer Claude models there. Is that accurate?**

That information is out of date for newer models. Claude Code 2.1.221, released August 4, 2026, re-enabled tool search on Google Vertex AI. The change has a model condition: it applies to Claude 4.5-generation models and newer ones, and the release didn't re-enable it for generations older than 4.5. Two checks settle your case. Confirm with `claude --version` that you run Claude Code 2.1.221 or later, and confirm that the model you use on Vertex AI belongs to the Claude 4.5 generation or a later one.